Twenty-five people is the ceiling for a workspace granted Red Team Access or Specialized Access in Anthropic's Cyber Verification Program. Seats go only to those who do the approved work themselves or directly supervise it. Only people fill the count, because workload identities sit outside it. A team that wants a twenty-sixth person can ask for additional seats in writing, which may be as simple as an email. The program calls these people Approved Users, and the workspace they share is the Granted Workspace.